**Short-term API key or SigV4 for Claude Platform on AWS: how do I pick?**

Ask one question: is the process that calls the API the same one that holds your AWS credentials?

If they are the same, SigV4 (AWS Signature Version 4 request signing) is usually simpler. A short-term API key is a time-limited token generated from AWS credentials, so any process able to generate one locally already has what it needs to sign requests with SigV4. Generating a token there adds a step without giving the process a capability it lacked.

If they are different, a short-term key fits. One process with AWS credentials creates the token and hands it to the other, for example an LLM gateway, which then makes the calls to Claude Platform on AWS with that token.